A Claude Enterprise team that wants session data without operating a collector or storage can fetch it on demand over HTTPS from Anthropic-hosted infrastructure, using the Compliance Access Key it already has. That pull model describes the local and remote session endpoints of the Compliance API. A team that prefers data streamed into its own systems has an admin set an OTLP endpoint plus content-capture settings, then maintains the collector and storage itself. That push model is OpenTelemetry logging, which is offered for Cowork and Claude Code.